**Q: Three of us have a group DM going in Slack with Claude. It isn't a channel, so what access does Claude have in there?**

With Claude Tag, a Slack group DM gets bundles from two places: the workspace's page and the **Slack** page. Both are on the **Channels** tab under **Claude's access** at `claude.ai/admin-settings/claude-tag`. The **Slack** page holds the baseline bundles for every connected workspace and channel, and the workspace's page holds the bundles added for that one workspace.

To see what Claude can reach in your conversation, look at those two pages. Don't assume that a group DM behaves like a one-to-one DM, because a one-to-one DM from a member who has connected a Claude account runs under that member's own claude.ai account.